A DevOps lead is creating credentials for an agent that will push bug-fix branches. Her pipelines run on every pushed branch and hold deployment secrets, so she wants to know how narrow the access should be.

For the Sentry autofix quickstart (anthropics/claude-quickstarts), the token is a fine-grained GitHub token for that one repository only, stored in `.env` as `GITHUB_TOKEN`. Contents is set to read and write, and Pull requests to read and write. Workflows stays at no access, so GitHub itself rejects a push that adds or edits a workflow file.

That setting doesn't stop existing workflows from running. CI that runs on every pushed branch will run the agent's branch too, before anyone has reviewed it. She therefore keeps secrets out of reach of push-triggered workflows.